**Q: I lose a lot of time checking court dockets by hand. Does the Litigation Legal plugin for Claude have anything that monitors them on a schedule?**

It has `docket-watcher`, which the Claude marketplace listing describes as a scheduled agent. Its scope is the court dockets for matters in the active portfolio. The agent pulls new filings, computes candidate deadlines, and cross-references against each matter's history and deliverables. The listing's wording on dates deserves attention: it says "candidate deadlines," so the computed dates are presented as candidates. Among the seven items shown under "What's included" for the Litigation Legal plugin, `docket-watcher` is the one labeled a scheduled agent.